**Does any `SKILL.md` at the root of my plugin upload change the manifest, or is there a trigger?**

There is a trigger. In a Claude Enterprise Plugins API upload, a top-level `SKILL.md` adds to the manifest (`.claude-plugin/plugin.json`) if its frontmatter declares plugin components under a manifest key, such as `commands` or `mcpServers`.

When it does, the server merges those keys into the manifest. One key is excepted: `hooks` stay with the skill and are not merged. Conflicts go to the manifest file, so if `plugin.json` and the frontmatter both set a value, the `plugin.json` value is the one kept.